**Odd one: my channel plugin's MCP server connects in Claude Code and its tools run fine, yet no incoming messages ever show up. We're on Enterprise.**

That pattern matches an organization where the managed setting `channelsEnabled` is disabled or unset. The setting is required on claude.ai Team and Enterprise plans and in Console organizations that deploy managed settings. Without it, the channel's MCP server still connects and its tools work, but the pushed channel messages never arrive in your session. A working connection therefore doesn't prove that channels, a research preview feature, are enabled. Look at the startup output, where a warning tells you to have an admin enable the setting.